Asked to write a short how-to for a climbing-gym membership app's team, a developer lists the clicks for making a credential that lets scripts manage their Claude Console organization. The credential is a Console Admin API key, and only someone with the admin role can create it.

1. Sign in to the Claude Console and open `platform.claude.com/keys/admin-keys`.
2. Click **Create admin key**.
3. Name the key and select a key expiration.
4. Click **Add**.

The how-to also needs a warning. When the Safety Cases API is available to the organization at the time of creation, the new key can read and respond to that organization's Safety Cases as well. This access can't be left out, so the team should limit who can create a key and who can hold one.